One or two orders are not enough to establish how often a customer usually buys, so such a customer cannot be judged against a personal ordering rhythm. The workaround is to use the business's median interval as the yardstick and to mark the result in the report as an estimate. Claude receives this instruction for customers with fewer than three orders from churn-signals.md, a reference file of the review-reputation skill in Anthropic's Small Business plugin.